After inheriting an auction-house cataloging tool, a contractor opens its two repositories in Claude Code. In the TypeScript lot-description service, Claude has Anthropic's current reference material to hand without being told to fetch it. In the older image-captioning project, that does not happen.

The imports explain the difference. The `claude-api` skill, an Agent Skill bundled with Claude Code that supplies Claude API reference material and SDK documentation, activates automatically when code imports an Anthropic SDK. For TypeScript or JavaScript that package is `@anthropic-ai/sdk`, and for Python it is `anthropic`. The lot-description service imports `@anthropic-ai/sdk`, so the skill loads.

The captioning project imports OpenAI's SDK. Code that imports another vendor's AI SDK is not a trigger. If the contractor wants Claude's reference material there anyway, typing `/claude-api` invokes the skill by hand.